The role question in the law-student plugin's cold-start interview (Anthropic's claude-for-legal repository) offers three choices. Option 1 is a currently enrolled law student: 1L, 2L, 3L or LLM. Option 2 is a recent graduate studying for a bar exam. Option 3 is someone else learning legal material for a non-academic reason, such as self-study, a career change or adjacent-field work. The answer feeds every skill's framing: bar prep jumps straight into drilling, students get study planning first, and the honor-code reminder is gated on role.